**Q: How do I generate the HTML report for an eval made with `/claude-api build-eval`?**

Run the report builder with Node and pass it the flow directory, `.claude/hillclimb/<flow>/`, where `<flow>` is your eval's name:

```bash
R="<base directory>/shared/evals/report"
B="$R/build-report.mjs"; [ -f "$B" ] || B="$R/build-report-lite.mjs"
node "$B" .claude/hillclimb/<flow>/
```

Replace `<base directory>` with the "Base directory for this skill" shown when the claude-api skill loads. The second line picks the builder: it uses the full builder, `build-report.mjs`, when that file exists, and falls back to `build-report-lite.mjs` when it doesn't. The same command therefore works whichever builder you have on disk. The report to open afterwards is `.claude/hillclimb/<flow>/report.html`.